# Lab notes: an entry bundle in a hex viewer

These notes record an inspection of an entry bundle from the Access Transparency transparency log, a beta part of Anthropic's Compliance API. A bundle is a batch of leaves, the entries that represent logged events, fetched from `GET /v1/compliance/transparency_log/tile/entries/{index}`. The byte values below are illustrative.

**Framing.** The response is `application/octet-stream`, so a JSON parser cannot read it whole. Suppose the first two bytes are `01 2C`. Read as a big-endian `uint16`, that is 300, so the next 300 bytes are the first entry. The two bytes after those give the length of the second entry, and the pattern repeats as the tlog-tiles specification describes.

**Contents.** The text column of the viewer shows readable JSON inside each entry. Bundles carry event plaintext, the canonical bytes of each Access Transparency event. This is why all transparency log endpoints require the Activity Feed's scope.

**Headers.** The request used the `.p/{width}` suffix, which selects a partial bundle that has not filled. The response had `Cache-Control: private, no-store`, because partial forms are superseded as the tree grows. A full bundle is immutable and comes with `Cache-Control: private, max-age=604800, immutable`. Bundles share these rules, along with addressing and errors, with hash tiles.

**Repeat fetch.** Some time later the same partial URL returned `404`. The bundle had filled, and requesting the full form succeeded. The client is responsible for that fallback, which tlog-tiles specifies and standard clients already implement.

**A different `404`.** A request for a position beyond the current tree size returns the same status. Falling back to the full form does not help there, since the tree has not reached that position.